**Refusing a file upload from Claude with `isError: true`**

A result with `resultType` `"complete"` and `isError: true` is how a remote MCP server declines a file on the first call of an upload from Claude. The result's `content` should hold a sentence that the user can act on. This applies to connectors that use the experimental File Uploads and Downloads extension (`io.modelcontextprotocol/files`), which may see breaking changes. Besides files it can't take, the server should refuse any call in which two files share the same `id`, and any call in which a file carries `data` that the server doesn't accept.